Exhibitor recommendations on the ADITUS Evo event platform, and the matching configurations that go with them, can each be deleted by ID through an AI assistant. A recommendation is removed with `delete_exhibitor_recommendations_by_id`, while a matching configuration needs the separate tool `delete_exhibitor_recommendation_matching_configurations_by_id`. The pair appears in the tool list of ADITUS Evo, the MCP connector that the Claude marketplace offers for this platform.